**`slws_` IDs: where they do and don't belong**

An `slws_` ID is the Claude Tag API's own identifier for a Slack workspace. It is used in an audit to match Bundle targets to workspaces, but it is the wrong value for List Slack Channels. That call needs Slack's ID for the workspace, found on the workspace object:

- `slack.workspace_id` by default
- `slack.workspaceId` in Java
- `slack.workspaceID` in PHP
- `Slack.WorkspaceID` in C# and Go

The API is in beta and serves Claude Enterprise organizations only.